**Does someone need edit rights to use the download button on my Claude Code artifact?**

Usually not. An artifact is a web page that Claude Code publishes to claude.ai, and it can offer a generated file such as a CSV through a download control. People in your Team or Enterprise organization can save files from most artifacts you share with them, even when they only have the **Viewer** role.

If a person with the **Viewer** role can't save a file, open the share dialog and try giving them a higher role, such as **Commenter**.

Outsiders are treated differently: people outside your organization whose only access is a public link can't use the download control on your page.